# Troubleshooting Guide: Why a Zoom User's Token Stopped Working

These checks draw on the token-lifecycle guide in the partner-built Zoom plugin (anthropics/knowledge-work-plugins). An authorization code is exchanged for an access token, which authenticates API calls, and a refresh token, which obtains the next access token.

**Error 4733, "Invalid authorization code".** Look at how long the exchange took. Zoom issues the code when the user clicks "Allow", and it lasts 5 minutes. Past that limit, the user must go through authorization again.

**Error 4735, "Invalid refresh token".** Inspect what the app saved after its previous refresh. A common mistake is to write the new access token and leave the old refresh token in place, which makes the next refresh fail. Both tokens have to be updated in the database.

**API calls return 401.** Ask whether the app called `https://zoom.us/oauth/revoke`. That call invalidates the access token and the refresh token immediately, and every API request made with the revoked token returns 401. Also check whether the app waits for a 401 before refreshing; the guide advises against that and recommends refreshing ahead of expiry with a 5-minute buffer.

**The cause is still unclear.** Go through the guide's four revocation cases:

1. The user re-authorized the app, so all earlier tokens for that user are invalid and new ones were issued.
2. The user removed the app, so all of that user's tokens are invalid until access is granted again by re-authorizing.
3. The app revoked the tokens explicitly, with immediate effect.
4. The refresh token reached the end of its lifetime, which varies, so refreshing is impossible and the user must re-authorize.